The **Credit top-ups** export, a download on an organization's Analytics page in Claude for Government, stopped being cut off at the last 30 or 90 days in release 2026.12.16.1. That release also cleaned up the page's **Download** menu: empty credit files were taken out of the menu and out of its ZIP archive.